Retrying a rejected tool request with better parameters is something language models can do, provided the validation message has reached their context window. When it has, the model can use the explanation to adjust its arguments and issue a new `tools/call`, the Model Context Protocol (MCP) method for running a tool. That condition is the starting motivation of MCP proposal SEP-1303, dated 2025-08-05, which has Final status and is preserved as a historical record.